**Q: Claude advisor tool: generally available? ZDR-eligible?**

It is still in beta, on select models, and it is eligible for zero data retention (ZDR). The tool lets an executor model consult a higher-intelligence advisor model during generation. The advisor's output is returned in the API response, and nothing is stored server-side afterward.

Eligibility comes with restrictions for Covered Models, such as Claude Opus 5.6. Those require 30-day data retention unless your organization qualifies to use them with zero data retention, and the rule holds when the Covered Model acts as the advisor. Claude Opus 5.5 is not a Covered Model.